**`anthropic-beta`: a header the forward proxy has to pass**

The `anthropic-beta` header has to get through any forward proxy in front of an MCP tunnel's setup component in Claude Enterprise. Its removal is the first suspect when the setup log shows a 401 after `registering certificate`. For a 404 with any message other than `Tunnel not found`, the header is one of two checks, and the other is that your images passed release verification. If the proxy strips the header, configure it to pass the header, then run setup again.